**I'm adding a creativity slider that maps to `temperature`. What minimum and maximum should it have on Claude API version `2023-06-01`?**

Give the slider a range of 0.0 to 1.0. That is the valid span for `temperature` on API version `2023-06-01`, and the Claude API rejects an invalid value with a 400.

Two limits apply. First, certain models have removed the parameter: Claude Opus 5.6, Claude Sonnet 5.6, Claude Opus 5.5, Claude Opus 5, Fable 5/5.1/5.2, Opus 4.8 and Opus 4.7 return 400 when they receive `temperature` (Claude Sonnet 5.6 can accept a default value before API version `2026-10-21`). Second, API version `2026-10-21` rejects any `temperature` on every model. Hide the slider and leave the parameter out in those cases.